**A base URL alone doesn't select Google Cloud on the command line**

Supplying just a base URL with `--google-cloud-base-url`, even in a shell where `GOOGLE_CLOUD_PROJECT` is exported, leaves the `ant` CLI off Claude Models on Google Cloud (Anthropic managed). At least one of three settings has to be present: the project, the workspace ID or the location. As command-line flags, those are `--google-cloud-project`, `--google-cloud-workspace-id` and `--google-cloud-location`.